A token count for a realistic Claude request involves more than the user's text. On Google Cloud's Google managed platform, the beta `count-tokens:rawPredict` endpoint accepts a system prompt, a thinking setting and tool definitions together with the conversation, the API version and the model ID. A tool definition pairs a name with a JSON schema for its input:

```json
"tools": [
  {
    "input_schema": {
      "type": "object",
      "properties": {
        "location": {
          "description": "The city and state, e.g. San Francisco, CA",
          "type": "string"
        }
      },
      "required": ["location"]
    },
    "name": "name"
  }
]
```

The body fields are `messages`, `system` (text blocks in an array), `thinking` (for example `{"type": "adaptive"}`), `tools`, `anthropic_version` and `model`.